**Decision guide: thin evidence in breakdown-to-next-report**

The breakdown-to-next-report skill of the Claude for Manufacturing plugin diagnoses a stopped machine from its sensor window, its maintenance history and close-out notes (the free text a technician writes about what they found), photographs and the manufacturer's manual. When one of these inputs is missing or weak, the skill gives Claude a specific instruction.

| Situation | What Claude is told to do |
|---|---|
| The asset has no sensor data, or the historian export is missing | Continue on history, notes, photos and the manual, and say clearly that sensor evidence was unavailable |
| The machine is new and has no history | Fall back to the manual and to sibling assets of the same model |
| Close-out notes are terse or useless | Report the coverage honestly instead of over-reading "fixed" |
| Photos are ambiguous | Describe what is visible, and assert no diagnosis from an unclear image |
| The current PM (preventive maintenance) plan is unavailable | Keep the PM-plan-adjustment step, reduced to a recommendation that first asks what today's interval is |

The first row comes up often. The skill calls missing sensor data very common, since most machines are not instrumented.

Evidence that is present but old needs its own check. For anything that comes from an export, Claude is told to check its freshness and to name the age of each source in the output. According to the skill, the normal failure here is a scheduled export that silently stopped. A diagnosis resting on a stale sensor window or stale history reads exactly like one resting on current data.